Pointing a Java application at the Anthropic-run Claude API in a Google Cloud project is done on the client builder. First add `com.anthropic:anthropic-java-google-cloud` beside `com.anthropic:anthropic-java` and keep the pair on one version, the latest. Then supply the backend when building:

```java
AnthropicOkHttpClient.builder()
    .backend(GoogleCloudBackend.fromEnv())
    .build()
```

The class passed to `.backend(...)` is `GoogleCloudBackend`, found in `com.anthropic.googlecloud.backends`. The result is the beta Java client for Claude Models on Google Cloud (Anthropic managed).